**Pull request description: chat bot for Claude spend limit requests**

*What this adds.* Managers can now see and resolve members' requests for a higher Claude spend limit from our team chat. The bot is built on the Spend Limits API, which has eight endpoints across two resources: spend limits and spend limit increase requests. Overall, the API lets a Claude Enterprise organization set a limit on each member, see where each limit is inherited from, and review or act on requests for more. This change covers only the third job, so it touches the four endpoints of the second resource.

*Commands.*

| Command | Endpoint | Scope |
| --- | --- | --- |
| Show requests | `GET /v1/organizations/spend_limit_increase_requests` | `read:spend_limits` |
| Show one request | `GET /v1/organizations/spend_limit_increase_requests/{id}` | `read:spend_limits` |
| Approve | `POST /v1/organizations/spend_limit_increase_requests/{id}/approve` | `write:spend_limits` |
| Deny | `POST /v1/organizations/spend_limit_increase_requests/{id}/deny` | `write:spend_limits` |

The API lists requests together with the context needed to decide on them, and the bot shows that context beside its two buttons.

*Notes for reviewers.* Denying is a `POST` just as approving is, so the deny button also depends on the write scope. The bot reads and writes, which means its Enterprise Admin API key needs both scopes.

*Before deploying.* Our primary owner has to create that key in claude.ai and choose `read:spend_limits` and `write:spend_limits` for it.

*Out of scope.* The research group asked whether the bot could serve its separate Claude Console organization. It cannot, because the Spend Limits API is not available to Claude Platform (Claude Console) organizations.